**The entity-compliance health audit (`--audit`)**

The health audit is Mode 4 of the entity-compliance skill in the corporate-legal plugin of Anthropic's claude-for-legal repository.

```
/corporate-legal:entity-compliance --audit
```

It looks beyond filing status and reviews five areas: filing compliance (overdue and unknown items), entity health, good standing gaps, foreign qualification gaps and intercompany agreement gaps. The filing compliance block of the output suggests running `--sweep`, the skill's one-at-a-time status walkthrough, to confirm unknown items. The report ends with numbered recommended actions, highest priority first.